Eager to finish a pilot, a developer at a manufacturing company plans to put the service that returns Claude Desktop settings on a public cloud URL, figuring that every laptop can reach it there.

The service is a bootstrap server, and its response can carry inference credentials. An unauthenticated or under-authorized endpoint leaks those credentials to anyone who can reach the URL. The endpoint should therefore be hosted on a private network rather than the public internet: a VPC, the corporate intranet, or behind the company's zero-trust access proxy. It doesn't need wider exposure, because reachability from managed devices is sufficient. Private hosting comes in addition to the server's other duties, which are verifying each caller's bearer token and checking that the caller is entitled to a configuration.